**Memo to a new teammate: trimming our log-triage agent's transcript**

Our triage agent calls the Claude API on Claude Opus 5.6 and searches logs over many turns. Once it has ruled out a service, the log excerpts it fetched for that service are of no further use, yet they stay in the conversation. Your task is to clear them with context editing.

Context editing fits because it targets this situation: old tool outputs that are no longer relevant, in a transcript whose structure we want to keep. We considered compaction, which summarizes, but nobody needs a summary of dismissed logs. Context editing deletes the content outright and writes no replacement.

To set it up, move the call to `client.beta.messages.*`, since the feature is in beta, and send the beta `context-management-2025-06-27`. Then add the strategy that clears old tool results under `context_management.edits`:

```json
{
  "context_management": {
    "edits": [{"type": "clear_tool_uses_20250919"}]
  }
}
```

Please treat one tool with care. Our incident-lookup tool returns the ticket details that the agent quotes in its final report. Claude Opus 5.6 gets no warning before tool results are cleared, and the same is true of Claude Sonnet 5.6 if we switch. Either run long sessions and verify that the model saves those details to memory before they disappear, or list the incident-lookup tool in `exclude_tools`.